Invoking Claude models is all that a security scan job's AWS role is permitted to do on Amazon Bedrock. Its one policy allows `bedrock:InvokeModel` and `bedrock:InvokeModelWithResponseStream` on these resources:

- `arn:aws:bedrock:*:*:inference-profile/us.anthropic.claude-*`
- `arn:aws:bedrock:*:*:inference-profile/global.anthropic.claude-*`
- `arn:aws:bedrock:*::foundation-model/anthropic.claude-*`
- `arn:aws:bedrock:::foundation-model/anthropic.claude-*`

The Claude Security plugin's CI.md, which covers running its vulnerability scans in GitHub Actions, says to give the IAM role only this policy.